`build-agent`, a skill in Anthropic's Small Business plugin, defines where a newly built skill needs an approval gate, a pause for the owner's permission. Every step that sends, spends, publishes or deletes gets one, and so does every step where the owner hesitated. It also warns against gating everything, saying that a skill which asks permission nine times is worse than doing the task by hand. Guidance on where gates belong and how to phrase them is in its file `reference/skill_authoring.md`.